Calendly's Claude marketplace listing includes three tools whose names refer to an invitee no-show:

```
meetings-create_invitee_no_show
meetings-get_invitee_no_show
meetings-delete_invitee_no_show
```

The three share the `meetings-` prefix with the listing's other meeting tools and the `invitee_no_show` ending with one another. They differ in the action named: one creates, one gets and one deletes the invitee no-show.